**How MCP calls, server tools and other blocks show up in a transcript**

A client reading a Claude Enterprise transcript of a session on a user's machine needs no separate block format for MCP tools, since their calls and results are converted to standard shapes. Most server tool calls and results get the same treatment, though not all. Where a block type falls outside text and those shapes, the reader sees bracketed text such as `[image content not shown]`, following the pattern `[<block type> content not shown]`. The standard shapes used by the Compliance API local session messages endpoint are the `tool_use` and `tool_result` blocks.